A recruiting app's home-made checker loops over signing keys and reports success when no error occurs. With an empty list, the loop never runs, and an unchecked summary of Anthropic's access records passes.

The Access Transparency transparency log (beta, read through the Compliance API) closes that gap. Its signed summary is a checkpoint, and the required keys are selected from those Anthropic's Published key fingerprints table lists as signing on the fetch date. A verifier rejects a newly fetched checkpoint in any of three cases:

* A required key is missing from the verifier key set.
* A required key has no signature line, or its signature does not verify.
* No key is required at all, for example because the verifier supports none of the algorithms.

The developer adds an explicit failure for the empty list, plus a check that every required key arrived in the key set.